Memory, as an Anthropic-provided tool on Claude Platform, leaves the behavior of every other tool untouched. It is orthogonal to them: web search, bash or any other tool in the request works the same with or without it. What memory contributes is a place where Claude can write facts down and retrieve them later. Those are facts that would otherwise be lost at the point when the context window resets.